To get a stronger second draft from Claude, say exactly what is wrong with the first. For a list of experiments, that means thinking on your own about which one is weakest, telling Claude which it is and what its flaw is, and asking for recommended improvements to every experiment. The principle that more specific feedback produces a better next draft is a key takeaway of lesson 15 in AI Fluency for Scientists, Claude Academy's beta course.